Every month Mirela, who manages a regional chain of bakeries, receives a spreadsheet export of sales. She would like a readable write-up with charts that she can open in a browser, and a developer friend has offered to automate it.

Her friend can follow `data_analyst_agent.ipynb`, an applied cookbook for Claude Managed Agents, Anthropic's hosted runtime for stateful, tool-using agents. The notebook builds an analyst agent that turns a CSV into a narrative HTML report using pandas and plotly. Working through it involves four steps. First, the developer configures an environment and an agent. Second, the dataset is mounted so the agent can work on it. Third, the developer streams the run. Finally, the generated artifacts are retrieved, which is how the HTML report gets back to Mirela. The notebook lives in the `managed_agents` folder of `anthropics/claude-cookbooks`.